**What is the Wealth.com listing in the Claude marketplace?**

Wealth.com is a listing in the Claude marketplace, found under plugins on claude.com, that brings estate-planning intelligence into Claude. Its intended users are financial advisors and their teams. The plugin gives Claude access to the material an advisor holds about clients, namely their estate plans, tax returns and documents. The listing sums up its purpose in one line: "Bring your clients' estate plans, tax returns, and documents into Claude — with instant snapshots, risk analysis, and advisor-ready summaries."